**Claude for Excel keeps my formulas intact when it edits, so can I skip checking its work?**

No, always review the changes before you finalize your work. The Claude for Excel add-in does update cell values while preserving formula relationships, so downstream cells recompute correctly, but review remains a recommended practice every time. The check has two yardsticks: your organization's standards and your own judgment. Verify that the outputs match both. For example, after asking Claude to populate a template or build a three-statement model from a trial balance, look over what changed, confirm that it follows your team's conventions, and decide whether the results make sense to you.